**All installs have switched: retiring the previous credential**

You have moved every install of a Claude Enterprise MCP tunnel to its new connect token, and the old one is still active. Ending it is a job for someone with the Owner or Primary Owner role. That person opens the tunnel's page in claude.ai under **Organization settings > Tunnels** and matches the old token using the partial **Token** value. The final action is to open that token's three-dot menu and choose **Revoke**.